**Handing a prompt migration to the terminal**

A museum's audio-tour service generates exhibit narration through the Claude API. Its one developer has been keeping a spreadsheet that lists each prompt and which Claude Opus 5.6 recommendation might apply, and the spreadsheet is taking longer than the migration.

Claude Code can do the updating. He can enter the `/claude-api` command with the target model and the address of Anthropic's prompting guidance for it:

```text
/claude-api update my prompts for claude-opus-5-6 using https://platform.claude.com/docs/en/build-with-claude/prompt-engineering/prompting-claude-opus-5-6. Only fix behavior that I confirm.
```

The final sentence matters. Prompts that run on Claude Opus 5.5 should be kept and changed only where a described behavior is actually seen, so the command asks Claude Code to limit its edits to behavior he confirms. The prompts being updated are the tour service's own, not anything inside Claude Code.